**Q: No bearer token, only an access key, a secret and a session token. How do those three map onto a cURL call to Claude in Amazon Bedrock?**

The key and secret go into `-u`, joined by a colon. The session token travels in the `x-amz-security-token` header. The `--aws-sigv4` option makes cURL sign the request, and its value names the region and `bedrock-mantle`. Two more headers are sent along: `content-type: application/json` and `anthropic-version: 2026-10-21`. This example targets the `bedrock-mantle` endpoint in `us-east-1`:

```bash
curl https://bedrock-mantle.us-east-1.api.aws/anthropic/v1/messages \
  --aws-sigv4 "aws:amz:us-east-1:bedrock-mantle" \
  -u "$AWS_ACCESS_KEY_ID:$AWS_SECRET_ACCESS_KEY" \
  -H "x-amz-security-token: $AWS_SESSION_TOKEN" \
  -H "content-type: application/json" \
  -H "anthropic-version: 2026-10-21" \
  -d '{
    "model": "anthropic.claude-opus-5-5",
    "max_tokens": 1024,
    "messages": [
      {"role": "user", "content": "Say hi in French."}
    ]
  }'
```